# Architecture review notes: adding customer-paid requests to an existing back end

A transcription product calls Claude along four paths and wants customers to pay for their own usage through Linked billing, the beta Claude Platform OAuth feature that charges a Claude API request to a linked customer's Claude organization. The reviewers went through each path.

1. **Live summaries on the Messages API (`/v1/messages`).** Approved. This endpoint can bill a customer, provided the request doesn't use billable code execution.
2. **An older service on OpenAI SDK compatibility (`/v1/chat/completions`).** Approved. It is the only other endpoint that can bill a customer.
3. **Overnight reprocessing with Message Batches.** Stays on the company's bill, because batches can't be charged to a customer.
4. **A research assistant on Claude Managed Agents.** Also stays on the company's bill, for the same reason.

One reviewer asked whether paths 3 and 4 could be supported. The route for requesting another endpoint is to contact Anthropic support.

Another asked whether customer-paid traffic would use the customer's throughput. It wouldn't. These requests still run in the company's own Claude organization, under the company's rate limits, usage tier, model access, service tier, data retention, and encryption keys.

The group recorded one assumption. The plan works only if Anthropic hasn't made the organization *limited to billing customers*, a restriction set on some organizations that pass Claude API access on to their customers. Under it, every model request must bill a linked user profile (the record that stands for a customer), paying for a request yourself isn't an option, and features that can't bill a customer can't be used at all. Paths 3 and 4 would then have to be removed, not just self-funded.